# Troubleshooting: type mismatch when listing memories with the Anthropic Go SDK

**Symptom.** Go code that calls the beta method `client.Beta.MemoryStores.Memories.List` in anthropic-sdk-go fails to compile when the result is assigned to a page of memories:

```go
var page *pagination.PageCursor[anthropic.BetaManagedAgentsMemory]
page, err = client.Beta.MemoryStores.Memories.List(ctx, memoryStoreID, listParams)
```

**Cause.** The declared element type is wrong. Listing the memories in a store returns a page whose items are a union type, `anthropic.BetaManagedAgentsMemoryListItemUnion`, and not plain `BetaManagedAgentsMemory` values.

**Fix.** Declare the variable with the union element type:

```go
// listParams is an anthropic.BetaMemoryStoreMemoryListParams
var page *pagination.PageCursor[anthropic.BetaManagedAgentsMemoryListItemUnion]
page, err = client.Beta.MemoryStores.Memories.List(ctx, memoryStoreID, listParams)
```

**Why the mistake is easy to make.** Neighbouring beta `List` methods page over the resource type itself:

- `client.Beta.MemoryStores.List` returns `*pagination.PageCursor[anthropic.BetaManagedAgentsMemoryStore]`. That element type matches the `*anthropic.BetaManagedAgentsMemoryStore` that `New`, `Get`, `Update` and `Archive` return on the same service.
- `client.Beta.MemoryStores.MemoryVersions.List(ctx, memoryStoreID, params)` requests GET /v1/memory_stores/{memory_store_id}/memory_versions and returns `*pagination.PageCursor[anthropic.BetaManagedAgentsMemoryVersion]`. The other methods of that service are `Redact` and `Get`, the second of which fetches one version by `memoryVersionID` with GET /v1/memory_stores/{memory_store_id}/memory_versions/{memory_version_id}.
- `client.Beta.Vaults.Credentials.List` takes a `vaultID` and an `anthropic.BetaVaultCredentialListParams`, requests GET /v1/vaults/{vault_id}/credentials and returns `*pagination.PageCursor[anthropic.BetaManagedAgentsCredential]`. A POST to that path, made by `New` with `anthropic.BetaVaultCredentialNewParams`, creates a credential and returns `*anthropic.BetaManagedAgentsCredential`.

Among these four list calls, only the one for memories uses a union.